The deny-path scan that Anthropic Sandbox Runtime (srt) performs on Linux invokes ripgrep, and unless configured otherwise it follows the setting `{ "command": "rg" }`. When ripgrep is supplied as a multicall binary, `argv[0]` can be overridden through the `argv0` field. Extra arguments go in `args`, and they are placed ahead of the ones srt adds itself. All of these fields belong to the option named `ripgrep`, which applies to Linux only.